**A second model name to update in agents that have an advisor**

Pointing an agent at Claude Fable 5.2 or Claude Mythos 5.2 while its advisor stays on Claude Fable 5.1 or Claude Mythos 5.1 breaks the rule that an advisor must be at least as capable as the executor it advises. In the Messages API the outcome is a 400 `invalid_request_error`, as it is for any advisor besides the two 5.2 models. Set the advisor's model as well, in a Claude Managed Agents agent too:

```json
"model": "claude-fable-5-2"
```

`claude-mythos-5-2` is the other accepted value under the beta advisor tool.